A product manager has a written specification and a stakeholder meeting on Friday. He wants something people can click through instead of another document.

Anthropic's announcement of the Claude Enterprise plan on September 10, 2024 described this use: product managers can upload product specifications for Claude to build an interactive prototype. Anthropic's broader claim was that combining expanded context windows with two Claude features, Projects and Artifacts, makes Claude an end-to-end solution that helps a team take an initiative from idea to high-quality work output. It gave two more examples from other roles. Marketers can turn market trends into a compelling campaign, and engineers can connect codebases for help troubleshooting errors and identifying optimizations.